A paralegal helping on a financial misconduct inquiry is asked whether a particular routine invoice was ever looked at. It never showed up in the investigation log, and he needs to know where to check. In the internal-investigation skill from the employment-legal plugin of Anthropic's claude-for-legal repository, every reviewed document gets one of two dispositions, so there is a record either way.

A document marked `surfaced` met one or more of the skill's pull criteria, the written tests for significance, and was added to the log as an entry. A document marked `reviewed-nothing-significant` was reviewed and met none of them; it is recorded in `documents-reviewed.yaml` with a one-line description only. If the invoice was reviewed and triggered nothing, the paralegal will find its line in that file.